Code that follows the events of a Claude Managed Agents session has to notice when a safety classifier refused a turn. Such a turn finishes, the session becomes idle, and the stream delivers `session.status_idle`, the event from which the refusal is detected. The Messages API differs, since it reports a refused stream on `message_delta`. Managed Agents support for these streaming refusals is a beta on the Claude API and Claude Platform on AWS.